Losing every feature that custom roles control is what happens to a Claude Enterprise user who is migrated without having a role. The loss lasts until the person receives a role or is switched back to the role they held before. During a Claude Cowork rollout, an admin prevents it by finishing role configuration first and then checking that each person on the migration list belongs to a group with a role assigned. Migrating users to custom roles comes after those two checks.